Calling `anthropic.messages.stream(...)` in the Anthropic Ruby SDK gives you more than raw events. It exposes various streaming helpers, including accumulation and SDK-specific events. One convenience is `stream.text`, whose `each` method yields just the text of Claude's reply as it arrives, ready to be printed piece by piece.

```ruby
anthropic = Anthropic::Client.new
stream = anthropic.messages.stream(
  max_tokens: 1024,
  messages: [{role: :user, content: "Say hello there!"}],
  model: Anthropic::Model::CLAUDE_OPUS_5_6
)

stream.text.each do |text|
  print(text)
end
```